**MCP config file in a `claude-code-action` workflow: where does the path go?**

It goes after the `--mcp-config` argument, inside the `claude_args` input. The Claude Code GitHub Action hands everything in `claude_args` to the Claude Code CLI, and `--mcp-config` takes the path to your MCP configuration:

```yaml
- uses: anthropics/claude-code-action@v1
  with:
    claude_args: "--mcp-config /path/to/config.json"
```

Replace `/path/to/config.json` with the real location of your file. If the step already has a `claude_args` value, append the argument to that string, as in `"--max-turns 5 --mcp-config /path/to/config.json"`.